**Clearer MCP status reporting in Claude Code**

Two gaps in MCP reporting were closed by Claude Code 2.1.359 (January 5, 2027). A finished background MCP task began to display the status message from its server where a raw task ID had been, and the message also became visible during the run in `/tasks`. Separately, a failure to load the user's claude.ai connectors started being reported, and the commands that report it are `claude mcp get` and `claude mcp list`.